**`user.interrupt` before an agent update**

`user.interrupt` is the event to use when a Claude Managed Agents session (beta) is `running` and its agent configuration needs an update. Send the event by itself, wait for the session to become `idle`, and then make the update. The wait matters because agent updates require the `idle` status. An open workflow run still blocks the update with a 400 error, and an interrupt does not end a run.